**What should I put in the prompt when I want Claude to make me an exercise routine and save it to Apple Notes?**

Cover three things: what you are working on, any limitations or goals, and the format that would help you follow through. You can also give the note a name. For example:

```
I've been dealing with knee pain, and my doctor recommended I strengthen
the muscles around it. Research appropriate exercises and create a routine
I can do on my own. Save this to my Notes app as "Knee Strengthening Routine".
Keep it scannable for my phone.
```

Saving requires the "Read and Write Apple Notes" desktop extension in the Claude desktop app on a Mac. Show the routine to your doctor or physical therapist before starting it.